**Superpowers (Claude Code plugin)**

Superpowers is a plugin listed in the Claude marketplace. Its tagline calls it a "Core skills library for Claude Code: TDD, debugging, collaboration patterns, and proven techniques", where TDD stands for test-driven development. The listing goes on to describe Superpowers as a comprehensive skills framework, and says that its purpose is to teach Claude structured software development methodologies.